**Claude called three of my tools in one response and only one is slow. Do all three have to go async, or none?**

Neither. On the Claude API, parallel tool use means that Claude calls several tools in one response, and some of those calls can be async. With a model that supports async tools, answer the slow call with a running result (`"status": "running"`) and send its outcome later. Answer the other calls in the same message:

```json
{
  "role": "user",
  "content": [
    {"type": "tool_result", "tool_use_id": "toolu_01",
     "content": "Started job 12. The tests are still running.", "status": "running"},
    {"type": "tool_result", "tool_use_id": "toolu_02",
     "content": "No lint errors."},
    {"type": "tool_result", "tool_use_id": "toolu_03",
     "content": "Current branch: main"}
  ]
}
```

The last two results have no `status`, so they are final. The async call must be to a custom tool that the request defines, and `tools` must include the wait tool, which lets Claude wait for a result: `{"type": "wait_20261101", "name": "wait"}`.